The project security review (PSR) was originally designed to catch security issues before the lengthy and expensive coding process, argues Anthropic Deputy CISO Jason Clinton in his July 21, 2026 article. Catching an issue at that point saved months of re-development. Clinton says the situation has changed: multiple prototypes of major features can now be created in hours, which makes detailed architectural review a less critical gate.